**Q: An internal site asks for a client certificate. I added `builtinBrowserClientCertificateHosts` to the local config file and Claude Desktop shows the value, but the site still gets no certificate. Why?**

Only machine-wide device management can set this key in Claude Desktop on 3P (third-party deployments). A value from the local configuration file or per-user Windows policy is displayed but not applied, a bootstrap server's value is ignored, and the Admin Console does not offer it. Set it machine-wide, and the change applies at the next start.

The key is a string array, available since 5.11492.0, and unset means no sites. A listed site that asks in the built-in browser or a preview pane gets the first matching certificate from the device's store, without a prompt. Unlisted sites get none, and these panes make no background requests to a host you declared unless an entry names it.